A newly created agent in the Claude Managed Agents beta is numbered 1, and the number goes up whenever an update changes the agent. An agent here is the reusable configuration of model, system prompt, tools, MCP servers and skills. The counter is added to the create response along with the ID and timestamps, in the field named `version`.